How hard a demand letter presses can range from "We hope to resolve this without further action" (`relationship-preserving`) through "If not cured within [N] days, we will consider our options, including litigation" (`measured`) to "Failure to cure within [N] days will result in immediate legal action, including [specific relief]" (`scorched-earth`). The `/demand-draft` skill in the litigation-legal plugin of Anthropic's claude-for-legal repository ties these lines to tone posture and offers inline alternatives where tone could shift, in this format:

> *The attached invoice of $X remains unpaid.* [or more assertive: *You have failed to pay the attached invoice of $X, due [date].*]